**Finding the time of an External Storage bucket's latest check**

Anyone who needs to know when an Anthropic External Storage bucket last had a check recorded can read an RFC 3339 timestamp from Terraform. External Storage is a bucket held in the organization's own cloud account, and Anthropic writes inference data into it. The timestamp has the type String and cannot be set in configuration. In the Anthropic Terraform provider's `anthropic_beta_external_storage` data source it is named `last_checked_at`, and it sits under `status.active`, `status.available` and `status.draining`.